More than 300 tools for working on business documents come with one Claude marketplace plugin, by its maker's count, and the maker calls the set a complete documents operations layer. In the division of labor the company describes, the intelligence is Claude's part, while the document infrastructure underneath is the vendor's part. That vendor, and the name of the plugin, is PaperOffice.